An insurance-quoting startup has Claude clean a claims dataset, save intermediate files and then fit a model. Long jobs sometimes return unfinished, and when the service resends the conversation, the cleaned files are gone.

The unfinished response from the Claude API carries the `pause_turn` stop reason, which means that the API paused a long-running turn of the code execution tool, Claude's sandbox for commands and files. To let Claude continue, the service passes the response back as-is in a subsequent request.

The missing files have a separate cause: the follow-up request left out the container ID. The response includes a top-level `container` object with an `id`, and that ID must go into the next request's top-level `container` parameter. In the Python SDK this looks like `container=response1.container.id`. Without it, the request runs in a new container, and files from earlier in the turn are lost.